**Why a Claude Code subagent stops rather than changing models**

A subagent that stops where it might earlier have moved to another model can be showing behavior introduced on November 4, 2026. In that day's release, Claude Code 2.1.318, stopping replaced the model switch for subagents under one condition. The condition is that "Ask each time" is the chosen value of the setting called "Switch models when a message is flagged".